Before registering an end customer for request attribution on the Claude API, check whether your database already holds a `uprof_` ID for that customer. If it does, reuse the stored value on new requests. If it doesn't, create the profile and save the returned ID on the customer's record straight away. This check matters because the create endpoint, `POST /v1/user_profiles`, is not idempotent. It belongs in a one-time onboarding step, not in the code path that runs for every message the customer sends.